A parking-garage operator prototyped its agent in Python and is now rebuilding the service in Go, with a billing component in Java. Field names copied from the prototype fail in both. The Claude Managed Agents (beta) SDKs spell the permission fields according to each language:

| Python and JSON | Java, PHP | C#, Go |
| --- | --- | --- |
| `evaluated_permission` | `evaluatedPermission` | `EvaluatedPermission` |
| `reason_code` | `reasonCode` | `ReasonCode` |
| `is_error` | `isError` | `IsError` |
| `permission_policy` | `permissionPolicy` | `PermissionPolicy` |

These are, in order, the outcome of a tool call's permission check, the code explaining an `auto` ask or deny, the error flag on a tool result, and the policy setting itself. C# and Go rename two more: the `configs` array of per-tool overrides becomes `Configs`, and the `evaluation` object on tool-use events becomes `Evaluation`. The Go service therefore reads `Evaluation` and `EvaluatedPermission`, while the Java component reads `evaluatedPermission`.